**My agent needs to install packages while it works. Where does that permission go, and what exactly does it cover?**

It goes in the environment, the Claude Managed Agents (beta) configuration that determines how a session's sandbox is built, networking and sandbox settings included. In Python:

```python
environment = client.beta.environments.create(
    name="build-env",
    config={
        "type": "cloud",
        "networking": {"type": "limited", "allow_package_managers": True},
    },
)
```

File writes, bash commands and other tool calls execute in that sandbox, and this setting lets code there reach public package registries and code hosts. Web search and web fetch are the exception, because they run outside the sandbox. Under `limited` networking the `allowed_hosts` list still applies to them. With no hosts listed, as above, they return no pages or search results, so add the hosts your agent needs if it uses those tools.